Claude Fable 5 flagged a gap in Base44's own evals (its tests of model output) while it was rebuilding Base44's system prompt, according to Anthropic's July 2026 customer story. The team wasn't testing for cache hits, even though a prompt change can break the cache, and at the scale of millions of users a broken cache drives up cost. The model raised this blind spot and corrected it.